Claude Mythos 5, 5.1 and 5.2 can have long conversations summarized automatically on Claude Models on Google Cloud (Anthropic managed), while Claude Mythos Preview does not appear among the supported models. Also covered are Claude Fable 5, 5.1 and 5.2, Claude Opus 4.6, 4.7, 4.8, 5, 5.5 and 5.6, Claude Sonnet 4.6, 5, 5.5 and 5.6, and Claude Haiku 5.5, via both Managed Agents and the Messages API. Claude Haiku 4.5 joins through Managed Agents only. The beta feature involved is threshold compaction.